**How an MCP server comes to hold a user's API credentials**

Later requests to a Model Context Protocol (MCP) server can reach an external API with credentials the server saved earlier, stored securely and bound to the identity of the user who supplied them. That user typed them straight into a branded form on an HTTPS page, hosted on a domain the user trusts, after the server sent them there. The 2026-07-28 MCP specification offers this sequence as an illustration, not a normative requirement, of URL mode elicitation, the mode in which a server points users to an external URL and whose design is subject to change.